**Do the Google-managed Claude models get a shorter list for SDK fallback?**

*I assumed that the Google managed option on Google Cloud would support fewer models than the Anthropic managed one. We want Claude Mythos 5.2.*

The lists are identical, and Claude Mythos 5.2 is on them. Client-side fallback, the SDK middleware that retries a refused request on the next model you list, is in beta on the Messages API for the same twelve models on the Claude API, Claude Models on Google Cloud (Anthropic managed), Claude Models on Google Cloud (Google managed), and Microsoft Foundry (hosted on Anthropic):

- Claude Fable 5.2, Fable 5.1, Fable 5
- Claude Mythos 5.2, Mythos 5.1, Mythos 5
- Claude Opus 5.6, Opus 5.5, Opus 5
- Claude Sonnet 5.6, Sonnet 5.5
- Claude Haiku 5.5